After months of feeding an AI agent details about suppliers, a restaurant owner worries that its memory will turn into a cluttered drawer where last spring's prices sit beside this week's. He wonders whether stored items are ever ranked, faded or put away.

Perseus Vault, a plugin that gives Claude durable memory across sessions, gives its stored entities a lifecycle. Its listing on the Claude marketplace calls this an agent-first design and names three parts of that lifecycle: Ebbinghaus decay, auto-promotion and archiving. Set against his three worries, decay concerns entities fading, auto-promotion concerns entities being raised automatically, and archiving concerns entities being put away. An entity is the unit that Perseus Vault's MCP tools store and link.